**Does it help to tell Claude why I need the scenarios?**

*This might be a silly question, but should I mention that I'm prepping for a meeting? It feels like irrelevant chatter in a prompt about budget numbers.*

It's relevant, so include it. When you ask Claude in a Claude app chat to compare budget scenarios, the decision context signals what kind of output you're after. A phrase like "board call in an hour" tells Claude that you want to see the shape of each scenario quickly, and that you aren't asking for a model to hand over to finance. A few words added to your budget split and the thing that might change are enough.